A machine learning engineer wants to run a safety evaluation against Claude from his own scripts this weekend. He assumes that a researcher needs permission first, so he has been holding off until he can reach someone at Anthropic.

No such step exists. Creating a Claude Console account gives immediate API access to the Claude model family, and nobody has to contact Anthropic beforehand.

Anthropic's External Researcher Access Program is a different matter. It provides free API credits to researchers working on AI safety and alignment topics that Anthropic considers high priority, and it requires an application. The program changes who pays for API usage; it is not the gate to the API. He can open a Claude Console account today, buy API credits, and apply for free ones separately.